The primary owner is the role that opens the Usage and Cost Analytics API (beta) to a Claude Enterprise organization. This person performs two actions, both in claude.ai and in a fixed order. The Analytics API is switched on first. After that, the primary owner creates a key with the `read:analytics` scope, which is the credential that the organization sends when it requests token usage or cost data.